**Programmatic grading: checks, fit and limit**

Programmatic grading scores a Claude app's output with code, which makes it deterministic and free. Typical checks are exact match, contains-substring, JSON validating against a schema, a classification label from a fixed set, code compiling, and a test passing. It fits a constrained output space (a number, a closed-set label, structured data, a pass/fail), where the check measures the answer and not the phrasing. On free-form prose with many valid wordings it becomes brittle, and a judge model should be used instead.